**Making an uploaded Skill apply to one request**

After a Skill (a folder of instructions for Claude) has been uploaded, a Claude API request uses it by identifying which Skill and which version it wants. In the Anthropic Python SDK, that identification is a small dictionary, where `skill.id` comes from the earlier `client.skills.create` upload:

```python
{"type": "custom", "skill_id": skill.id, "version": "latest"}
```

Code execution has to be turned on for the request as well. The dictionary goes into the `skills` array of the `container` configuration passed to `messages.create`, the location known as `container.skills`.